**Keeping a draft-07 MCP schema working**

A Model Context Protocol (MCP) schema written for draft-07 but carrying no version declaration is treated as JSON Schema 2020-12. Adding this field marks it as draft-07 while the update is pending:

```json
{ "$schema": "http://json-schema.org/draft-07/schema#" }
```

The later rewrite may touch two constructs: `prefixItems` takes over positional array validation, and the pair `dependentSchemas` and `dependentRequired` replaces `dependencies`. Declaring draft-07 first and then adopting 2020-12 features is the migration strategy that SEP-1613, created on 2025-10-06, suggests.